**Moving an existing task into a Cowork project**

*I started a task on its own and then moved it into a project. I assumed it would pick up everything the project has, folders included. Correct?*

Only partly. Where an organization deploys Claude Desktop with its own model provider, a task you move into a Cowork project can use the files you added to that project. It can't use the folders you connected to the project.

Moving the task back out doesn't undo this. The task keeps its access to the project's added files after it leaves the project again.